Long sessions in a lab-notebook assistant are shortened by the app itself: it summarizes older experiments and keeps the latest turns intact. A teammate insists the whole mechanism must be rebuilt, because replacing old turns changes the history in front of Claude's kept reasoning.

A rewrite is not required. It is true that keep-tail compaction like this, and background compaction, have no append-only client-side form on the Claude API without the `compact-2026-09-04` beta (on-demand compaction). Preserved thinking still leaves room for the existing scheme. When your own code summarizes or cuts older turns, either remove the thinking from the kept turns or send `prefix_mismatch_behavior: "drop_block"` under `thinking.block_binding`. A planned drop after your own summary is a legitimate use of `drop_block`.

Measure the scheme the product already has, choose `error` or `drop_block`, and record the decision.